# Questions and answers: the shape of `ThinkingConfig` in the Python Agent SDK

**What is `ThinkingConfig`?**
It is the type that controls extended thinking in the Python Agent SDK, supplied through the `thinking` option of `ClaudeAgentOptions`. It is a union of three `TypedDict` classes:

```python
ThinkingConfig = ThinkingConfigAdaptive | ThinkingConfigEnabled | ThinkingConfigDisabled
```

**Which variant leaves the decision to the model?**
`ThinkingConfigAdaptive` does. With `type` set to `"adaptive"`, Claude adaptively decides when to think.

**Which one needs a number?**
`ThinkingConfigEnabled`, whose `type` is `"enabled"`, requires the integer `budget_tokens`. That number is the specific token budget for thinking.

**Does `"disabled"` always switch thinking off?**
No. `ThinkingConfigDisabled` turns thinking off only where the model and provider allow it.

**Can every variant choose how thinking text is returned?**
Two of them can. `adaptive` and `enabled` accept the optional key `display`, and `disabled` has only `type`. The permitted values come from this literal:

```python
ThinkingDisplay = Literal["summarized", "omitted"]
```

A fixed budget with summarized thinking text looks like this:

```python
from claude_agent_sdk import ClaudeAgentOptions

options = ClaudeAgentOptions(
    thinking={"type": "enabled", "budget_tokens": 20000, "display": "summarized"}
)
```

**Is `display` always sent on to the model?**
It is not sent in one case. For earlier models that Claude Code recognizes, namely Opus 4.6, Sonnet 4.6, Haiku 4.5 and earlier, Claude Code doesn't pass the field on providers such as Amazon Bedrock and Google Cloud's Agent Platform. Those models use their default there, so a `display` value written for Haiku 4.5 on Google Cloud's Agent Platform is not applied.